**My spinner waits for `session.status_running` from a Claude Managed Agents stream, and some days it never starts. The agent does reply. Is the event optional?**

Look at the order of your calls. If the client sends the message and opens the stream afterward, a fast status transition can be emitted before the connection exists, and it will never arrive on that stream. The Managed Agents stream doesn't replay current state or historical events, so connecting late doesn't bring you up to date on the status either. To read what you missed, list the session's events:

```
GET /v1/sessions/{id}/events
```

The lasting fix is to open `GET /v1/sessions/{id}/events/stream` first and send the message once it is connected, so that quick transitions happen while you are listening.